Model quality came first, but mission alignment with higher education perhaps mattered more when Syracuse University decided which AI company to work with. That is how Jeff Rubin, who led the university's Claude rollout, explained the decision in a customer Q&A. He named a high ethical standard, safety and values as the things that lined up with Syracuse's goals, and said the university had been treated from the start as a partner instead of a customer. The company he was describing was Anthropic.